**A separate cache breakpoint for the top of a custom system prompt**

On Bedrock, Agent Platform, Foundry or a gateway, and also when experimental betas are turned off, the upper part of a custom system prompt in Claude Code can have its own cache breakpoint. Claude Code 2.1.334 introduced this on December 1, 2026. To get it, the prompt given to `--system-prompt` needs a marker line directly below that upper part:

```
You review changes in this repository.
__SYSTEM_PROMPT_DYNAMIC_BOUNDARY__
The task for this run is to check the parser.
```